**Linking and nesting Asana tasks**

Recording a dependency between Asana tasks means sending task gids, the string identifiers Asana uses, in the request's `data` body. They go under `dependencies` for `POST /tasks/{task_gid}/addDependencies`, or under `dependents` for `addDependents`. To undo such a link, the API offers `removeDependencies` and `removeDependents`. Nesting new work beneath an existing task is a separate operation in which the child takes on its parent's workspace; the asana-api skill in Anthropic's claude-tag-plugins repository gives that call as `POST /tasks/{task_gid}/subtasks`.